**Q: Both choices in Claude's connector dialog box drop me straight onto our permission screen. Should I start debugging our `idp_hint` code?**

Save that for last. When **Continue with Claude** and **Use a different login** behave the same in this beta sign-up flow, look at the browser first. If it's logged in to your product, your server might skip to its permission screen for either option. Log out and try again.

Next, see whether your authorization URL has its own `idp_hint` value. In that case Claude doesn't add `idp_hint=claude`, and you should tell Anthropic support about it.

With those two ruled out, check the code that handles `idp_hint`, because your server might not be reading the parameter.